Each morning, a database engineer named Hana types the same reminder into Claude Code: check with me before you use this particular tool. She worries about the day she forgets to type it, and she does not want to block the tool entirely because she often needs it.

Ask permissions turn that reminder into configuration. Claude Code added them in version 1.0.72 (August 11, 2025), letting users have Claude Code always ask for confirmation before using specific tools. Hana configures them through a slash command in her session:

```
/permissions
```

With an ask permission in place for the tool, Claude Code requests her confirmation every time it wants to use it. She keeps access to the tool, and she no longer has to repeat the instruction in her prompts.